**Q: My understanding is that Claude Duet always asks permission before it sends or buys anything. Correct?**

Not always. Claude Duet, Anthropic's proactive agent app designed around Claude Opus 5.5, handles reading, drafting, and preparing work without asking. For important actions, with sending an email and making a purchase as Anthropic's examples, it is built to check with you beforehand. Anthropic states plainly, though, that it won't ask first in every case. One example it gives is a task you have scheduled: when Claude Duet runs that task, it may go ahead without checking with you. Keep that exception in mind when deciding what to schedule.